# How to set up Claude Cowork to repurpose a webinar

These steps follow Claude Academy's "Repurpose content across channels" use case, a 10-minute Marketing task for Claude Cowork. The result is a blog post, a LinkedIn thread, and short social posts drawn from one webinar and written in your voice.

1. **Add connectors.** A connector lets Claude work directly with one of your tools, and you control permissions and access. Add one for each tool you want Claude to use. HubSpot lets Claude read your published blog posts so the new draft matches your live voice and structure. Google Drive (optional) lets it write long-form drafts to Docs for review and pull brand assets. Notion (optional) lets it read the content calendar so the angles don't duplicate what is already scheduled.

2. **Build a working folder.** Drag the transcript and slides into one folder on your machine. Attendee questions and a brand-voice guide are optional additions. Give Claude access to the folder in the Claude desktop app. Claude reads from it and writes the drafts back to it.

3. **Create a project if the task recurs.** If you will do this after every webinar, make a project from the parent Webinars folder so instructions, memory, and scheduled runs stay attached.

4. **Send the prompt.**

```
Draft a blog post, a LinkedIn thread, and three short social posts from this webinar. Match the voice of our recent HubSpot posts, and lead each piece with the strongest point from the talk rather than a recap of the agenda.
```

5. **Review the drafts locally**, then publish from wherever you normally do.